**Structuring Claude Enterprise groups**

Groups in Claude Enterprise work best when they map to job functions and distinct usage patterns, not to org chart boxes or regions. "Engineering" and "Sales" are more useful for consumption management than "North America" and "EMEA." Functional groups also improve smart reports, which show what spend is producing, because a report scoped to a team yields findings specific enough to act on. Admins should begin with 4–6 groups and split one only when usage patterns clearly diverge. More than 8–10 groups becomes hard to manage.